The paging log in Anthropic's On-Call Kit (anthropics/oncall-kit) records Claude's page and no-page decisions, and it rotates once a month. At rotation, the current file is moved to `paging-log/{{YYYY-MM}}.md`, where the placeholder stands for the year and month, and a fresh `paging-log.md` is started. Inside the file, entries are ordered newest first. The template marks where they go with this comment:

```
<!-- entries append below, newest first -->
```